`limit` is an optional integer on requests to the Claude Code Analytics API, the Admin API that reports daily Claude Code usage. It sets the number of records per page. Leave it off and the page size is 20; the highest value it accepts is 1000. The request below asks for pages of the maximum size:

```bash
curl "https://api.anthropic.com/v1/organizations/usage_report/claude_code?\
starting_at=2025-09-08&\
limit=1000" \
  -H "anthropic-version: 2026-10-21" \
  -H "x-api-key: $ANTHROPIC_ADMIN_KEY"
```